**Worked example: preparing a payment demand with `demand-draft`**

Suppose an in-house lawyer wants a letter demanding payment of an overdue invoice and uses the `demand-draft` skill from the litigation-legal plugin in Anthropic's claude-for-legal repository. The intake shows `strategic_block: partial`, and the matter file holds an earlier demand letter.

*The strategic block.* This part of the intake covers leverage, BATNA, tone and privilege filters. Because it is partial, the skill has Claude offer two paths before the pre-draft gate, the checklist that precedes drafting; a value of `skipped` triggers the same prompt. The lawyer can return to the intake:

```
/demand-intake [slug] --resume-strategic
```

The alternative is to proceed anyway. The letter would then be usable, but its strategic sections would be generic, and each section resting on a skipped question would carry `[SME VERIFY: [specific question]]` inline.

*Tone and signer.* Claude is told not to assume either one, and to read the earlier letter because prior demand correspondence establishes the register. The lawyer picks measured, assertive or aggressive, weighing the relationship, the amount and the likelihood of litigation. The signer may be the lawyer, the client, the GC (general counsel), or instructed solicitor/counsel.

*Response window.* The skill gives 14 days as common for payment demands, compared with 30 days for cure and 7 days for cease-and-desist. The contract or protocol may set the window, so the lawyer checks there too.

*Marking.* According to the skill, a settlement communication needs "without prejudice" or "without prejudice save as to costs", while an assertion of claim often doesn't. Jurisdiction matters, so Claude is to ask when unsure.